A procurement lead posts in the team channel about a vendor contract: "is this okay?" The in-house lawyer has a long review finished, but a chat thread calls for something shorter.

For this moment, the vendor-agreement-review skill in Anthropic's commercial-legal plugin (part of the claude-for-legal repository) defines a Slack-sized summary of two lines and a link. Its template is:

```
[Counterparty] [type] — NEEDS WORK. 1🔴 (uncapped liability §8.2), 2🟠. Full review: [link]. Needs [GC] approval.
```

The summary opens with the counterparty and the agreement type, followed by a verdict such as "NEEDS WORK". Issue counts come next, by severity color; the template shows one red issue, uncapped liability in §8.2, and two orange ones. It ends with a link to the full review and says whose approval is needed, shown as `[GC]`. The procurement lead learns the status and the approver, and the detail stays in the full memo.